An integration polling the Compliance API's Activity Feed needs a signal that no newer events are left to read. That signal is a response in which `has_more` is `false`, reached while paging toward newer activities with `before_id`. At that point the reader is caught up to real time. The value to take as the new cursor is `first_id` from that final response.